**Application security guidance grounded in how engineers use Claude**

Catching risk earlier in the software development lifecycle (SDLC) is the goal of agentic application security guidance that reflects real development practice. To reach it, Pi Security studies the tasks engineering teams delegate to Claude, their workflows, and the points where security-relevant decisions are made. The information comes through the Claude Compliance API, which Anthropic makes available to Claude Enterprise plans and Claude Platform customers.